Amara administers a build machine where Claude Code signs in with an API key. She has a claude.ai account too, and she wants the build machine's session to send a status note to another of her sessions. The send fails with this text:

```text
this session signs in with an API key, an auth token, a profile or workload identity, so it can't send under your claude.ai login
```

The feature she is trying is cross-session messaging, where one Claude Code session sends a message to another. The message points to the way the sending session signed in. A session that authenticates with an API key, an auth token, a profile or workload identity can't send cross-session messages under the user's claude.ai login. Amara's API key puts the build machine's session in that group, and the same limit would hold if it used any of the other three methods.